Two requests reach a law firm's IT administrator on the same morning. One lawyer wants help marking up a contract without leaving Word, and another wants help finding material scattered across team chats and shared sites. Claude for Microsoft 365 covers both, through two separate routes. Add-ins from the Microsoft Marketplace put Claude inside Word, Outlook, Excel and PowerPoint, so the first lawyer can redline a contract with tracked changes and turn the analysis into a memo without leaving the app. The Microsoft 365 connector, a link that gives Claude access to data in the suite, lets it search and analyze content in Outlook, Teams, SharePoint and OneDrive, which answers the second request. Outlook appears in both lists: it has an add-in, and the connector reaches its content.